**Q: Who pays when someone tags Claude in a Slack channel, and what stops the bill from running away?**

Your organization pays. Claude Tag, available on Team and Enterprise plans, bills channel work by usage, drawing on the organization's usage balance, which is an amount that an Owner funds. The cost doesn't fall on the person who typed `@Claude`. The control you're looking for is the spend limit: an Owner sets it, and it caps how much of the usage balance Claude Tag can use each billing period. One-to-one DMs from members with a connected Claude account are handled separately and bill to that member's seat.